Getting from an untested MCP server to a reviewed report begins with an XML file of question-and-answer pairs:

```xml
<evaluation>
   <qa_pair>
      <question>Find the user who created the most issues in January 2024. What is their username?</question>
      <answer>alice_developer</answer>
   </qa_pair>
</evaluation>
```

Next comes setup, with `pip install -r scripts/requirements.txt` and an exported `ANTHROPIC_API_KEY`. Then `scripts/evaluation.py` is run against the server, and finally the report is reviewed. These four steps form the complete evaluation workflow of the mcp-builder skill in the anthropics/skills repository that Anthropic maintains on GitHub.